**Q: Does srt's TLS-terminating proxy generate a separate key for each hostname, and how many certificates does it hold on to?**

It does not use a key per hostname. When `network.tlsTerminate` is set, Anthropic Sandbox Runtime (srt) mints leaf certificates, the ones presented to the sandboxed client for the hosts it connects to, and these certificates share one key per CA (certificate authority). As for retention, the proxy keeps the leaf certificates of the 256 most recently used host names. The number matches the default of `maxTunnels`, but that setting limits how many tunnels are terminated at once.